Which Claude models know how much room they have left in a conversation and plan their work to fit it? The answer is Claude Sonnet 4.5 and Claude Haiku 4.5, and no others, so Claude 4.6 and later models are not on the list. These two follow the unused portion of the context window, their token budget, from turn to turn and arrange tasks around it. Anthropic calls this behavior context awareness. Of the pair, Claude Sonnet 4.5 has already been retired on platforms that Anthropic operates.